# Test plan: confirming that dynamic prompt text is gone

**Goal.** An assistant on Sonnet 5.5 used to render values into its Claude API requests on every turn. Sonnet 5.5+ has preserved thinking, under which replayed `thinking` blocks need the `system` prompt, the `tools` and earlier messages to match what was sent before. This plan checks that the fix holds.

**Preparation.** Capture a multi-turn conversation at the HTTP layer, one request body per line, with `thinking` blocks and `signature` values as the API returned them. Keep the file out of version control.

**Procedure.** Diff each request against its successor:

```text
python3 shared/preserved-thinking-migration/prefix_diff.py captures/conversation-0001.jsonl
```

Every consecutive pair yields `MATCH` or `MISMATCH`; a mismatch comes with a verdict and an attribution line that points to the change.

**Cases.**

| Old behavior | Sign of a regression |
|---|---|
| Current time written into the system prompt | a change reported at `system[0]` |
| Today's date written into the `lookup_order` description | `tools: lookup_order description changed at char 23` |
| `<reminder>` block added to a user turn, then stripped later | `messages[2] (user) content[1] (text) removed` |

**Validity condition.** Each pair also prints `replayed thinking blocks in the later request: N`. Score a pair only when N is above 0. At 0 no block existed to check, so the result is not evidence about preserved thinking. The opening pair of a conversation often shows 0 and can be skipped. If every pair shows 0, find out whether the harness strips thinking, and capture again before drawing a conclusion.

**Pass criteria.** All scored pairs report `MATCH`, none of the three regression signs appears, and at least one pair replayed a thinking block.